**Q: I want my Claude Managed Agents agent to delegate only to agents I've saved, never ones it makes up. How?**

Disable `inline_agents`. In a `multiagent_20261001` configuration (beta Create Agent endpoint, POST `/v1/agents`, header value `managed-agents-2026-04-01`), both `subagents` and `workflows` have this setting, which allows unsaved agents defined on the spot and is enabled by default. Once it's disabled, that member's `predefined_agents` list of saved agents must name at least one:

```json
"multiagent": {
  "type": "multiagent_20261001",
  "subagents": {
    "type": "enabled",
    "inline_agents": {"type": "disabled"},
    "predefined_agents": ["<agent ID>"]
  },
  "workflows": {
    "type": "enabled",
    "inline_agents": {"type": "disabled"},
    "predefined_agents": ["<agent ID>"]
  }
}
```

Cover both members, since each has its own setting.